**Why an Azure deployment needs its own key vault**

An Azure role reaches across an entire key vault, so it can't confine a self-hosted Claude Managed Agents server to a name prefix. Give the deployment a dedicated key vault that uses Azure role-based access control. The identity that the server runs as then gets a custom role, assigned on that key vault. You build the role from a file in the archive after replacing its `SUBSCRIPTION_ID` placeholder, and that file is `iam/azure-key-vault-role.json`.